A copywriter at an advertising agency built her own tagline plugin in claude.ai and asked the agency's developer to push a corrected file through his deploy job. The job already updates the agency's brand-voice plugin, so it seemed like a small favor.

Ownership decides whether the job can help. Both plugins sit in a `manual` marketplace, but the Claude Platform Plugins API treats them differently. The tagline plugin is member-owned, so the API cannot upload to it, and the copywriter stores new versions herself in claude.ai.

The brand-voice plugin is organization-owned, and for that one the developer uploads a version through the API. One caution applies to those uploads: if the plugin is not pinned, meaning fixed to a chosen served version, members can lose it through content scanning.